Migration from the legacy global routing opt-out on Claude Platform was automatic. An organization that had opted out to keep Claude inference in the US had its workspace configured with these inference geo settings:

| Setting | Value |
| --- | --- |
| `allowed_inference_geos` | `["us"]` |
| `default_inference_geo` | `"us"` |

The first setting limits which geos the workspace can use, and the second applies when a request omits `inference_geo`. Existing data residency requirements stay enforced, every request made with the workspace's API keys keeps running on US-based infrastructure, and no code changes are needed.